**Confirming that Claude Approvals blocks a merge**

Claude Approvals enforcement ends with a test. Both starter policies include this rule, which asks for two people on a change under `.claude/`:

```yaml
  - purpose: "A change in a .claude folder takes two people."
    paths: ["**/.claude/**"]
    nested: inherit
    verdict: { claude: comments, seats: 2 }
```

Open a GitHub pull request that changes a file under `.claude/`. When the check finishes, its title reads **Waiting on human review from any person (1/2)**, and GitHub's merge box lists the check as required.